**Some `role_assignment_granted` events have a `basis` and others don't. Can I read "no basis" as "a human shared it"?**

Not reliably. In the Claude Compliance API feed (`GET /v1/compliance/activities`), `basis` states why a role was granted automatically instead of through someone sharing the resource, and it's absent in other cases. A direct share is one such case; the grant to the owner of an ordinary new project is another. History matters too: automatic grants recorded before the field existed (September 2026) lack it, as do Claude Desktop project moves recorded before the value "desktop_project_move" existed (November 2026). A present `basis` marks an automatic grant, while a missing one has several possible explanations.